**Q: Widget is a blank rectangle. I import ext-apps from a CDN. Why?**

The CDN import is the cause. According to the `build-mcp-app` skill in the `mcp-server-dev` plugin, an MCP app widget shows as a blank rectangle with nothing rendered when its CDN `import` of ext-apps (`@modelcontextprotocol/ext-apps`) is blocked, because that import makes transitive SDK fetches. The widget's iframe runs under a `sandbox` attribute and a restrictive Content-Security-Policy that allow almost nothing external. The fix is to inline the `ext-apps/app-with-deps` bundle instead of importing it. The skill's `iframe-sandbox.md` reference shows the bundle-inlining pattern.